**Q: I've always used `includeCoAuthoredBy` to control attribution on commits in Claude Code. Still the right key? And is `includeGitInstructions` the same thing?**

`includeCoAuthoredBy` is deprecated. To hide or change commit and PR attribution in Claude Code, use the `attribution` setting instead.

`includeGitInstructions` does a different job. Claude Code puts built-in commit and PR instructions into Claude's context, and this setting can remove those instructions. It can go in any settings file: user (`~/.claude/settings.json`), project (`.claude/settings.json`), local (`.claude/settings.local.json`), or managed. So choose `attribution` when you care about the credit shown on commits and pull requests, and `includeGitInstructions` when you want the built-in git guidance out of the context.